The prefix check on thinking blocks concerns the content sent before a block. For Claude Haiku 5.5, a thinking block (the content block holding the model's reasoning) stays valid only while the `system` prompt, the `tools`, and all earlier messages are unchanged. A request that fails the prefix check might return a 400 error, and it also might not. Messages API code that calls Claude Haiku 5.5 therefore needs to identify both outcomes and handle each of them.